Marta's documentation helper in Claude Code launches without complaint but never opens a file. She had expected a warning, since a colleague once saw "Agent would be spawned with zero tools" for a broken helper.

That refusal applies when a subagent's `tools` list has entries and all of them fail to match a usable tool. Claude Code skips it in two other cases that also end with no tools: the `tools` list is empty, or `disallowedTools` removes every entry in it. In both, the subagent launches without tools. Marta finds that her `disallowedTools` removes each tool she listed, which explains the missing warning.

Leaving out the `tools` field altogether is different again. It never triggers the refusal, and it gives the subagent every tool available to subagents.